A weather-briefing service for sailors talks to Claude through Google's Agent Platform over plain HTTP. Its developer, used to the Claude API, is about to put the model name in the JSON and the version in a header.

On Claude Models on Google Cloud (Google managed), both items sit elsewhere. The model is named in the URL path, and the version is a request-body field spelled `anthropic_version`, with an underscore, instead of the `anthropic-version` header.

The URL path contains this segment:

```text
.../publishers/anthropic/models/{model}
```

The URL then ends in one of two suffixes. `:rawPredict` is the ending for a call that doesn't stream, such as an overnight forecast summary. `:streamRawPredict` is a separate endpoint used for streaming, which suits a briefing read live on screen. The developer therefore chooses streaming by changing the URL's ending. This layout does not apply to Claude Models on Google Cloud (Anthropic managed).